**Annotated template: the ADR format of the `/architecture` skill**

The `/architecture` skill in Anthropic's Engineering plugin defines a Markdown template for an Architecture Decision Record (ADR), a written record of a design decision. The template reads as follows.

```markdown
# ADR-[number]: [Title]

**Status:** Proposed | Accepted | Deprecated | Superseded
**Date:** [Date]
**Deciders:** [Who needs to sign off]

## Context
[What is the situation? What forces are at play?]

## Decision
[What is the change we're proposing?]

## Options Considered

### Option A: [Name]
| Dimension | Assessment |
|---|---|
| Complexity | [Low/Med/High] |
| Cost | [Assessment] |
| Scalability | [Assessment] |
| Team familiarity | [Assessment] |

**Pros:** [List]
**Cons:** [List]

### Option B: [Name]
[Same format]

## Trade-off Analysis
[Key trade-offs between options with clear reasoning]

## Consequences
- [What becomes easier]
- [What becomes harder]
- [What we'll need to revisit]

## Action Items
1. [ ] [Implementation step]
2. [ ] [Follow-up]
```

**Header.** The title line carries a number and a title. Three fields follow it: a Status chosen from four values (Proposed, Accepted, Deprecated or Superseded), a Date, and the Deciders, who are the people whose sign-off is needed.

**Body.** Six sections come in a fixed order. Context describes the situation and the forces at play, and Decision states the proposed change. Options Considered, Trade-off Analysis, Consequences and Action Items complete the record. The last of these is a numbered checklist of implementation steps and follow-ups.

**Options.** Each candidate receives a table with four rows. Complexity is rated Low, Med or High, while cost, scalability and team familiarity each take an assessment. Pros and cons are listed below the table, and Option B repeats the layout of Option A.

**Consequences.** This section has three bullets. One says what gets easier, one says what gets harder, and one says what the team will have to revisit.